**Send two things, collect three: the AWS exchange**

Start by sending your customer on AWS two items: the supported AWS regions, and the check that shows whether an AWS organization policy blocks Anthropic. Both should reach the customer before a region is chosen. In return, ask for the customer's AWS account ID, the region that they settled on, and a bucket name that is new. Those three values are the bucket details that Enterprise Frontier Safeguards (EFS) on Claude Platform requires for a customer-held Amazon S3 bucket.